Is a separate parsing step needed once a Claude Managed Agents (beta) webhook has passed verification in Rust? No. A handler goes from the raw request body and headers to a usable event in one line, because the method that checks the delivery's signature and timestamp also parses the delivery and returns the resulting event when the checks succeed. In the Rust SDK that method is `verify` on `client.beta().webhooks()`:

```rust
let parsed_event = client.beta().webhooks().verify(&body, &headers)?;
```